`/signature-request` is the command that runs the signature-request skill in Anthropic's Legal Productivity Plugin (anthropics/knowledge-work-plugins). Its usage line is:

```
/signature-request $ARGUMENTS
```

The argument hint is `"<document or contract to send>"`. The skill carries a warning marked Important: it assists with legal workflows but does not provide legal advice, and documents should be verified to be in final form before they are sent for signature.